**A tool ran on a turn that ended with `max_tokens`. How?**

*My logging code calls `runner.generate_tool_call_response()` after every streamed turn, just to record it. A file got written on a turn that was cut off. Python tool runner, Claude API.*

That method is not a passive read: calling it executes the tools. Gate it on the turn's `stop_reason`. Only `tool_use` and `pause_turn` mean the conversation continues. For any other value, `max_tokens` included, leave the loop immediately and never call `generate_tool_call_response()` for that turn.

```python
message = stream.get_final_message()
if message.stop_reason not in ("tool_use", "pause_turn"):
    break  # do not run tools
```

This applies to the beta runner created with `client.beta.messages.tool_runner(..., stream=True)`.